A prominent "leads not authorities" header marks the research roadmap that a student receives from Anthropic's legal-clinic plugin. To produce it, Claude is instructed to read the clinic's state jurisdiction and practice areas from `~/.claude/plugins/config/claude-for-legal/legal-clinic/CLAUDE.md`, state the issue in specific terms, and assemble the roadmap. Where the student has uploaded earlier research, the instructions also call for synthesizing it and finding what is missing. These steps make up the plugin's `research-start` skill.